**Briefing: the "What If the Scaler Built This" plugin**

"What If the Scaler Built This" is a plugin listed in the Claude marketplace on claude.com. Its author is Lex from SigmaStudioz. The plugin includes a single skill, which carries the plugin's name in lowercase, hyphenated form: `what-if-the-scaler-built-this`.

The listing opens its description with the words "Change the scale before committing". The idea is to look at a plan at a different size from the one proposed, and to do so before the commitment is made. According to the listing, four things are examined:

1. **The smallest real test.** The skill's description words this as "the smallest real test that can fail".
2. **The breaking multiple.** This is the multiple at which the plan breaks.
3. **Waves.** Isolated parts are rolled out in waves.
4. **The runaway check.** This check is aimed at automation that acts alone.

For the fourth item, the listing adds a detail: the runaway check includes considering the blast radius. In ordinary engineering use, blast radius means how far the effects of a failure reach. Within this skill, that question is attached to automation acting on its own.

These descriptions are the plugin listing's own account of what the skill covers. The marketplace page offers an "Add to Claude" link and shows `what-if-the-scaler-built-this` as the only item under "What's included".